When a customer of yours should no longer get zero data retention (ZDR) on Claude Platform, the action to take is on the traffic: quit sending their requests with ZDR. No profile edit does that on your behalf. What happens to the profile afterward depends on Enterprise Frontier Safeguards. A customer who has it through your company keeps their mark, and for one who doesn't, you can clear the `efs_edc_20261119` eligibility mark from the user profile.